**Q: One of our exports has a time column with no indication of minutes or hours. Will quote-build just work it out from the size of the numbers?**

It won't. In the Claude for Manufacturing `quote-build` skill, data whose time unit is undeclared is not used for that operation until the plant says what the unit is. The dataset's `time_unit_flag` is carried onto the internal sheet. The skill itself states setup in hours and run in minutes per piece. Where a routing or other record does declare its unit, converting between minutes and hours is exact, and the skill shows the conversion once, as in "routing 7.00 min/pc = 0.117 h/pc".